**Which settings live on the agent and which on the environment in Claude Managed Agents? I keep mixing them up.**

Split them by the question that each one answers. The agent holds the model, the prompt, and the tools. The environment determines where those tools and the agent's code run, and it offers two choices: a cloud environment, in which Anthropic runs the sandbox, or a self-hosted sandbox on your own infrastructure. A sandbox is the isolated workspace where commands execute and files get edited. Because the model, prompt, and tools are never set on the environment, the agent definition stays the same whichever location you choose. Claude Managed Agents is in beta.